**Where the `findings` key has to be written**

The `findings` key chooses who can close classifier findings in Claude Approvals, and it belongs on a rule that satisfies three conditions:

1. The rule omits the `if` key.
2. The rule covers the file that the finding is on.
3. The rule is in the policy file that decides for that file.

Several lists can apply to one file. A person's resolve alone closes the finding only when each of those lists includes that person.